**Decision guide: what to do with synthetic test cases**

The Claude Cookbook recipe "Generate synthetic test data for your prompt template" (August 2024) has Claude invent values for a prompt template's variables through the Claude API. Once those generated test cases exist, three choices follow.

**Should the cases measure the prompt or improve it?**
The recipe names both uses. To find out how Claude handles realistic inputs, evaluate it on the test cases. To raise performance, add the test cases to the prompt as multishot examples, meaning several input and output pairs that demonstrate the task. This second use needs an output for each input, called a golden answer: the ideal response to that test case.

**Who writes the golden answers?**
Two routes are offered.

- The developer writes the answer from scratch.
- Claude writes an answer, and the developer edits it to taste.

A person is involved on either route, as the author in the first and as the editor in the second. For a support bot's test question about a product return, that means either composing the ideal reply from the policy text directly, or asking Claude for a draft and revising it until it reads the way the bot should respond.

**How many examples belong in the prompt?**
The recipe leans toward many. It describes giving Claude examples as perhaps the best way to improve its performance, and it said in August 2024 that with the advent of prompt caching there had never been a better time to add a large number of examples to a prompt.